Nadia supports forty Windows laptops at an engineering firm. One designer tries to open a session on a remote build machine from Claude Desktop and gets the card "Ask your IT team to fix the configured SSH program".

In a Claude Desktop SSH remote session, this card can point at the program named by the `sshClientPath` setting, which picks the SSH client that the app uses. Nadia selects **View details** on the card to read that program's path. She then checks whether the file is missing, can't be run, or is too old, since any of these produces the card. Because the laptop runs Windows, she has one more check: a Git for Windows client, or a client installed per user, must meet its own conditions, and a program that misses them triggers the same card.